For starting ads from a Claude chat, one marketplace plugin lists six launch tools: `launch_campaign`, `launch_search_campaign`, `launch_pmax_campaign`, `launch_meta_ad`, `launch_tiktok_campaign`, and `launch_cloned_ad`. Alongside them sit `clone_tiktok_ad`, `list_campaigns`, and `pause_campaign`, plus three tools named for ad accounts: `connect_ad_account`, `list_ad_accounts`, and `get_account_performance`. These account and campaign tools are part of AdWhispr Ads.